Dana, an IT specialist at a state transportation agency, wants staff to log in to Claude for Government with their usual agency credentials. She has a link to her identity provider's metadata and is looking for a box to put it in. There isn't one, because a SAML single sign-on connection in Claude for Government reads the metadata only from what a tenant administrator pastes and never fetches it from a URL.

Dana downloads the federation metadata XML file from her provider. On the tenant's Identity and access page she opens the SAML section and pastes the whole document into the **IdP metadata XML** field. She also checks one setting on the provider side: it must sign the SAML assertion. Signing only the response does not meet the requirement.